**`{"type": "enabled", "model": ...}` as an advisor setting**

`{"type": "enabled", "model": ...}` is the value that gives a Claude Managed Agents (CMA) session an advisor, a model that the agent consults for advice. It is assigned to the `advisor` member of the agent's `multiagent` block, and no tool definition accompanies it.

```
"multiagent": {
  "advisor": {"type": "enabled", "model": ...}
}
```

The `model` field names the advisor model. Once the setting is in place, advice shows up as thread events on the session's event stream. The `advisor_tool_result` blocks that the Claude API's beta advisor tool returns are not how a CMA session delivers it.